# Polling a Message Batch for its results

A Message Batch is a set of Claude Messages requests that the Message Batches API processes asynchronously, so the output is collected in a later step. The developer polls the status of the batch, which means checking it repeatedly, and retrieves the results after processing has ended. Access opens at the earlier of two moments: when all messages in the batch have completed, or when 24 hours have passed.